An insurance-quote assistant has collected two years of fixes: extra prompt lines, reminders injected by code, and rules added after one bad week. Its developer plans to switch the model to Claude Fable 5.2 and carry everything across untouched, reasoning that it all worked before.

That migration should include a review of the prompts and of the harness, which is the code that builds requests and runs tools around the model. In Anthropic's testing, some instructions and interventions designed for earlier models raised cost on Claude Fable 5.2, some caused side effects, and some no longer had an effect.

The items to reconsider are standing instructions to delegate, a token budget shown in the prompt, harness code that edits earlier turns, the "treat that answer as done" lines, instructions to think less, writing style rules, and accumulated rules, notes, and memories.